# Choosing storage hosts for Claude connector file transfers

With file transfers, an experimental feature, tools on a remote MCP server receive files from Claude (uploads) or return files to it (downloads). The storage has to support the right requests, and its host needs Anthropic's approval.

**Check the storage first.** Uploads need storage that accepts a whole file in a single `PUT` or `POST` request. Downloads need storage that serves a file to a `GET` request, in byte ranges if it can.

**Then check how you will show control.** Anthropic approves a host when it can confirm that you control it.

| Where the files live | What approval takes |
|---|---|
| Your MCP server's domain | The request is enough. |
| Another domain of yours | Your own website or documentation shows that the domain is yours. |
| Generated names, entered as a wildcard such as `*.downloads.example.com` | You own the domain and control every name under it. List `downloads.example.com` separately if you use it. |
| A bucket or account host on a storage provider's domain | You enter the exact host name, and a reviewer can ask you to confirm that it's yours. |

If the developer portal refuses a bucket or account host, serve the files from a host on your own domain.

**Rule out what Claude refuses.** Claude rejects URLs on IP addresses and on another company's storage or CDN host that all its customers share. It also rejects any other unapproved host, with one exception: Claude can get files from your MCP server's own host, and send files to it with `include` credentials. Even a design that routes every file through the server needs at least one approved host.

**Count the list.** You can request up to 50 full host names across all regions. Include the MCP server's host when files pass through it.